**Must an MCP client call `server/discover` first?**

*I read that `server/discover` is "mandatory" in the Model Context Protocol, so I figured my client has to call it before anything else. Correct?*

No. In Model Context Protocol (MCP) version `2026-07-28`, `server/discover` is a mandatory RPC, but calling it is optional for a client. The RPC returns a server's supported protocol versions, capabilities and identity, which helps when you want to select a version up front. A client may skip it, send any request directly, and handle a version error if one comes back. That error is `UnsupportedProtocolVersionError`, and it lists the server's supported versions, so the client can retry with a mutually supported one or show the user an error when there is none.